Enterprise Frontier Safeguards (EFS) for customer traffic, which a company offers to its own customers, uses one supported-model list for both the Claude API and Claude Models on Google Cloud (Anthropic managed). The list has 16 entries, all in beta on the Messages API. Three are Claude Fable models (5.2, 5.1, 5), seven are Claude Opus models (5.6, 5.5, 5, 4.8, 4.7, 4.6, 4.5), four are Claude Sonnet models (5.6, 5.5, 5, 4.6), and two are Claude Haiku models (5.5, 4.5).